Purchase records at a pet-supply company live in a data warehouse, while newsletter sign-ups sit in a hosted CSV file. The company's data engineer wants both brought in and organized around individual customers.

Claude can do this ingestion through the Faraday connector, which lets it operate the engineer's account on Faraday, a customer context platform. Ingesting customer, order and event data takes two kinds of objects. Connections link Faraday to where the data lives: warehouses, cloud storage, SaaS sources or hosted CSVs. Datasets then map the source columns into per-person Traits and into event Streams.

The engineer can ask Claude in plain language to wire up a Connection to the warehouse and another to the CSV, and then to set up Datasets that map their columns. The connector's tools include `create_connection`, `create_dataset`, `create_trait` and `create_stream`.